Administrators of Claude Desktop found five more settings listed in the release of 2026-11-12, v5.11492.0. File downloads over SSH and WSL took `all`, `limited` or `none` in the beta key `remoteFileDownloads` (JSON `codeSurface.remoteFileDownloads`), which the app had read since 5.1231.0. Auto mode's classifier model was a string in `autoModeClassifierModel` (`workspace.autoModeClassifierModel`). Sites allowed a client certificate in the built-in browser and preview panes formed the string array `builtinBrowserClientCertificateHosts` (`builtinBrowser.clientCertificateHosts`). Enforcing Required organization for Claude Console sign-in was the boolean `enforceConsoleSignInOrgList` (`authentication.enforceConsoleSignInOrgList`). The deployment's logo was a string in `deploymentLogo` (`appearance.deploymentLogo`).